**Q: The dcf-model skill handles all its own spreadsheet rules and error checking, doesn't it?**

No. The dcf-model skill in Anthropic's anthropics/financial-services repository, which builds discounted cash flow models, uses a separate skill named `xlsx` for all spreadsheet operations. The `xlsx` skill supplies standardized formula construction rules, number formatting conventions, automated formula recalculation through the `recalc.py` script, and error checking and validation. Every Excel file that the dcf-model skill creates must follow the `xlsx` skill's requirements, which include zero formula errors and proper recalculation. The dcf-model skill does add its own visual presentation standards on top, such as its fill color palette.